An associate facing a large body of decisions, statutes, and commentary would rather spend the week on analysis and strategy than on the first read-through. The groundwork involves spotting precedents that matter, drawing out the key principles, and boiling down complicated arguments. Claude can do that work quickly across large volumes of text, and wanting to expedite legal research this way is an indicator for using it.